**Measuring prompt cache use in a Claude dream**

To see how much of a dream's input went into or came out of the prompt cache, look at two numbers. The Claude Dreams API (beta), which runs dreams as asynchronous jobs that reorganize a memory store from past sessions, reports cache writes as one figure that spans the 5-minute and 1-hour durations together. It reports cache reads as a second figure. Within the dream's `usage` object, writes appear as `cache_creation_input_tokens` and reads as `cache_read_input_tokens`.